**`end_turn` while an async call is running**

A `stop_reason` of `end_turn`, with no tool call, can arrive on the Claude API while an async tool call (a custom tool call answered with `"status": "running"`) is unfinished. Claude may do this to answer the user or to report on one call while another continues. A loop that exits here never delivers the result. It should instead wait for a running call to have output and send it as late results in a `user` message, with no wait call to answer. Claude can then call tools or end the turn again, and the loop repeats until no call is running.